**Anthropic Java SDK 0.6.0: raw responses, timeouts and a breaking change**

Version 0.6.0 of the Anthropic Java SDK was released on 2025-03-05. Its client features included support for raw response access and the ability to configure timeouts granularly. The release had one breaking change: the client's multipart form-data implementation was refactored. Bedrock and Vertex support shipped in this version too.